**True or false: five claims about MCP servers in Claude Managed Agents**

The MCP connector (beta) lets an agent in Claude Managed Agents use tools from Model Context Protocol (MCP) servers. Judge each claim before reading the answer.

**1. The access token for a server goes in its `mcp_servers` entry.**
False. No token is provided when the agent is created. The session supplies authentication by referencing a vault, a collection of credentials registered beforehand. The reusable agent definition therefore contains no secrets, and different sessions can authenticate with different credentials.

**2. An agent can declare 25 servers as long as their names are unique.**
False. The ceiling is 20. Names must also be unique and 1–255 characters long, URLs can run to 2,048 characters, and every entry needs `type`, `name` and `url`, with `type` set to `"url"`.

**3. You can turn off one tool without listing all the others.**
True. Omit `default_config` and disable the tool in `configs`; the remaining tools stay enabled.

```json
{
  "type": "mcp_toolset",
  "mcp_server_name": "github",
  "configs": [{ "name": "delete_repository", "enabled": false }]
}
```

**4. An MCP `configs` entry has the same fields as a built-in toolset entry.**
False. It accepts `name`, `enabled` and `permission_policy` and nothing else. There is no `type` field, and the web settings of `web_search` and `web_fetch` do not apply.

**5. Every supported platform identifies servers by URL.**
False. The connector is in beta on the Claude API, Claude Platform on AWS, Claude Models on Google Cloud (Anthropic managed) and Amazon Bedrock. On Amazon Bedrock, AgentCore Gateways are used in place of server URLs, and the default permission policy is also different.